The owner of a garden-center chain wants to move its plant-care chatbot to a different Claude model, and her only evidence so far is a colleague's remark that the answers "feel sharper." A deploy decision needs an eval: a set of input examples, a way to run the app on each one, and a way to grade each output.

The piece that ties these together is the runner, which can be a script or a test file. For this Claude API app it does five jobs. It loads the saved customer questions, runs the chatbot against each, grades every answer, writes per-case results to disk, and prints a summary line. That line reports the headline score together with a confidence interval. Without the interval, she could not tell whether a small gain after the switch was signal or noise.